**What does a single memory look like when I list a store through Bedrock?**

This is a sample `memory` item from a List Memories response in the Claude API beta on Amazon Bedrock:

```json
{
  "id": "mem_011CZkZ9X2dpNyB6YbtxvB6e",
  "content_sha256": "ba7936d94c84d948a2232088f78228f175df6a8353b2d5bc9228eee5794a0024",
  "content_size_bytes": 28,
  "created_at": "2026-03-15T10:00:00Z",
  "memory_store_id": "memstore_01Wf3kQ8tZxB2mVr7HcJ4aNd",
  "memory_version_id": "memver_011CZkZBJq5dWxk9fVLNcPht",
  "path": "/preferences/formatting.md",
  "type": "memory",
  "updated_at": "2026-03-15T10:00:00Z",
  "content": null
}
```

Three IDs appear: `id` starts with `mem_`, `memory_store_id` with `memstore_`, and `memory_version_id` with `memver_`. You also get the memory's `path`, the `created_at` and `updated_at` timestamps, `content_sha256`, `content_size_bytes`, and a `type` of `"memory"`. The `content` field is `null` because the default `basic` view leaves it out; pass `view=full` to include it.